Thinking titles are short status lines that show users what Claude is working on while it thinks. The feature is in beta on Claude 4 and later models. To receive titles in place of the thinking summary, send a streaming request with the `thinking-display-titles-2026-12-01` beta header and set `thinking.display` to `"titles"`. The relevant fragment of the request body is:

```json
"thinking": { "display": "titles" }
```